**Q: Model limits in code. Possible for Fable 5.2?**

Yes, through the Models API, the part of the Claude API that lets a program query a model's limits and capabilities. Claude Fable 5.2 is covered, and its model ID on the Claude API is `claude-fable-5-2`.

A typical use is a routing layer or internal model picker that needs to know what a model can handle. It can ask the Models API programmatically, so nobody has to copy figures into a table by hand. For reference, the published specifications of Claude Fable 5.2 include a 1M-token context window, a maximum output of 128K tokens on the synchronous Messages API, and text and image input with text output.